A session started with the Claude Agent SDK on one machine leaves its transcript in local JSONL files, which by default live under `~/.claude/projects/`. To pick up that same session from another host, the transcript has to be copied somewhere both hosts can reach, such as a database, a key-value store, or an object store of your own. The piece that does this mirroring is a `SessionStore` adapter. One condition applies: the host that resumes must use a working directory that matches the one where the session began.